**Q: What problem did Shopify merchants have with analytics before Sidekick came along?**

Getting useful insights often meant learning ShopifyQL, which is Shopify's query language. Andrew McNamara, Shopify's Vice-President & Head of Machine Learning, explained it in Anthropic's Shopify case study: "A lot of merchants would have to really learn how to use ShopifyQL and get pretty deep into it to get insights they needed." The case study describes this as a significant barrier between merchants and the data-driven decisions that could transform their businesses. Sidekick, Shopify's AI commerce assistant built with Claude on Google Cloud, was meant to address that barrier, and it translates natural language into ShopifyQL queries.